**Q: How do the two containers in the Claude Enterprise MCP tunnel Docker Compose reference talk to each other, and what timeouts do they use?**

The proxy listens on port 8080, and the tunnel client reaches it by its Compose service name, `mcp-proxy`. These are the relevant lines in `config/mcp-proxy.yaml`:

```yaml
listen_addr: ":8080"
shutdown_timeout: 30s
tls:
  cert_file: /data/tls.crt
  key_file: /data/tls.key
```

And in `config/tunnel-client.yaml`:

```yaml
proxy:
  url: http://mcp-proxy:8080
  allow_non_loopback: true
drain_timeout: 60s
```

The Compose file gives each service a longer `stop_grace_period` than its timeout: `35s` for the proxy and `70s` for the client. Don't publish port 8080 with a `ports` entry. The proxy doesn't authenticate its caller, so any process that reaches it can reach your MCP servers.